`container` appears in Claude API responses that use the code execution tool, and it matters when such a response stops with `pause_turn`, the signal that the server-side tool loop paused. The continuation request should send the container's ID back. A request without the ID runs in a new container, and files created earlier in the turn are lost.